**Where to add Microsoft 365 in Claude, by plan**

The Claude plan decides where the Microsoft 365 connector gets added. On Free, Pro, Max, or Ultra, no organization-level enablement is involved. After Microsoft Entra admin consent is in place, a person opens Customize > Connectors, locates Microsoft 365, selects "Connect," and chooses "Work or school account" if prompted. Team and Enterprise organizations need an Owner to act first by going to Organization settings > Connectors and following "+ Add," "All available," Microsoft 365, and "Add to your team."